A developer adds a "Disconnect my Claude account" button to a desktop note-taking app. The first attempt puts `connection_id` in the request, and the revocation endpoint answers `unauthorized_client`.

For signing in with Claude, currently a Beta Service, a revocation request (the call that ends tokens) sends `token`. A sign-in has no user profile, and its token response contains no `connection_id`, so neither identifier applies.

The note-taking app is a public client, the kind of client that sends no client assertion. A public client sends only two fields in a revocation request: `client_id` and `token`. If it sends `connection_id` or `user_profile_id`, the revocation endpoint returns `unauthorized_client`. Removing `connection_id` and sending `token` alongside `client_id` gives the request the right shape.